Full of enthusiasm, a culinary school teacher drafts a menu-planning project that demands an improved AI output, a comparison of AI systems, an annotated chat log, a recorded narration, a learning journal, and a personal policy statement. It feels bolted together, and he dreads grading it.

Claude Academy's Teaching AI Fluency course points him toward a smaller design. The "Assignment Architecture" exercise, in the lesson "Designing assignments for AI Fluency," asks educators to review the possible assignment components with an AI and then choose 2-3 components that work together coherently for their purposes. It also says to adapt those components to feel natural within the course context and to ensure the workload is manageable for both students and the educator. He might keep the improved AI output and the annotated chat log, shape both around menu planning, and drop the rest.